**Accepted #if blocks, pragmas and null-forgiving operators in the C# SDK**

Adding an overload, or passing an argument that `netstandard2.0` lacks, is an accepted use of a target-framework `#if` without an `#else` in the Anthropic SDK for C#, provided that is all the block does. An `[Obsolete(..., true)]` override on a platform client (a subclass of `AnthropicClient`) may be wrapped in the following:

```csharp
#pragma warning disable CS0809
```

Inside `src/Anthropic.Tests`, the null-forgiving `!` passes as well. All three are on the repository-specific "Don't report these" list in `REVIEW.md` of anthropics/anthropic-sdk-csharp.